**Enabled the sandbox in Claude Code, and now a command fails. Where do I start?**

Start with the error message. Take the text that the failed command printed and look it up on the "Troubleshoot Bash sandboxing" page of the Claude Code docs.

Bash sandboxing limits Claude's shell commands while they run, so a command you approved can still fail. For example, if you started Claude Code in `~/my-app`, this write to your home folder is blocked by default:

```bash
touch ~/notes.txt
```

It fails with `Read-only file system` on Linux and WSL2, or `Operation not permitted` on macOS. To check the default access and what each permission mode does, use the "Bash sandboxing reference" in the same docs.